**What cases does a Python handler for Claude's bash tool need to branch on?**

Just two, decided by the input of each `tool_use` block named `bash`. If `restart` is set, restart the shell and report that. Otherwise, run `command`. Here `bash_session` is your persistent shell object, with `restart()` and `execute_command()` methods, and `response` is Claude's reply:

```python
tool_results = []
for content in response.content:
    if content.type == "tool_use" and content.name == "bash":
        if content.input.get("restart"):
            bash_session.restart()
            result = "Bash session restarted"
        else:
            command = content.input.get("command")
            result = bash_session.execute_command(command)

        tool_results.append(
            {"type": "tool_result", "tool_use_id": content.id, "content": result}
        )
```

Both branches end at the same append, so each `tool_use` block gets one `tool_result` carrying its ID. Send the complete `tool_results` list back in the next `user` message.